**Hi! First project on the Claude API here. The tutorial I'm following uses Claude Sonnet 4.6 with tools. Would I lose any features by choosing Claude Sonnet 5?**

Only one platform feature was missing. Claude Sonnet 5 (`claude-sonnet-5`), released June 30, 2026 as the next generation of the Sonnet family, supported the same set of tools and platform features as Claude Sonnet 4.6, with the exception of Priority Tier, which was not available on Claude Sonnet 5. It offered a 1M token context window and 128k max output tokens.

Check the tutorial's request settings, though. On Claude Sonnet 5, non-default values for `temperature`, `top_p` or `top_k` returned a 400 error, and so did manual extended thinking with `budget_tokens`.